**Q: We're tidying up group names in Claude Enterprise. I assume I can rename any RBAC group through the API, even the ones our identity provider created?**

Not those ones. The Claude API's beta Update RBAC Group endpoint updates the name of an RBAC (role-based access control) Group:

```
POST /v1/organizations/rbac_groups/{rbac_group_id}
```

Groups provisioned by an identity provider carry the source type `"scim"`, and they cannot be modified via the API, so this endpoint will not rename them. Groups created through the API have the source type `"direct"` instead. Note that the update uses `POST` on the group's own path, with the group's ID in place of `{rbac_group_id}`.